# Pull request: add a Google Cloud client and a mocked test

**What changes.** Our Rust worker gains a client for Claude Models on Google Cloud (Google managed), plus a test of our request-building code. Both rely on the Anthropic Rust SDK, which is in beta.

**Dependencies.**

```bash
cargo add anthropic --features vertex
cargo add anthropic --features test-util
```

The SDK provides one client per cloud platform. Each is gated by a Cargo feature (an opt-in part of the crate), and each module sits under `anthropic::platforms`. That is why the first command is required before the import below.

**The new client.**

```rust
use anthropic::platforms::vertex;

let client = vertex::ClientBuilder::from_env()
    .region("global")
    .project("my-project")
    .build()?;
```

**Why `vertex` and not `google-cloud`.** Google Cloud has two clients, split by who manages the offering. We use the Google-managed one, whose feature and module are both `vertex`. Claude Models on Google Cloud (Anthropic managed) would need the `google-cloud` feature and the `google_cloud` module.

**The test.** `test-util` enables `anthropic::transport::mock::MockHttpClient`. The test queues a reply, sends our params through the client that the mock provides, and checks both directions:

```rust
let api = MockHttpClient::new();
api.push_message(Message::mock("Hi!"));

let params = MessageCreateParams::builder()
    .model(Model::ClaudeOpus5_6)
    .max_tokens(1024)
    .messages([MessageParam::user("Hello, Claude")])
    .build();
let message = api.client().messages().create(params).await?;

assert_eq!(message.text(), "Hi!");
assert_eq!(api.last_request().json()["max_tokens"], 1024);
```

The first assertion confirms that the queued "Hi!" came back. The second reads the request that the mock recorded last and verifies the token limit we sent.

**For reviewers.** The test calls `api.client()`, so it covers our params and our reply handling. It doesn't construct the Vertex client.